Tunde maintains an automation that reads a long shipping timetable in a browser. Each downward move covers too little of the page, and he wonders how to ask for a bigger jump and whether the distance is counted in pixels.

In the Claude Messages API, the browser `scroll` tool controls distance with the optional `scroll_amount` field. The unit is scroll-wheel notches, not pixels. The allowed range runs from a minimum of 1 to a maximum of 10, and the default is 3. Tunde's calls left the field out, so each one moved 3 notches. The largest single move he can request is 10 notches:

```json
{
  "scroll_direction": "down",
  "target": { "type": "coordinate", "x": 500, "y": 300 },
  "scroll_amount": 10
}
```

A value such as 25 falls outside the permitted range.